**Our city agency has no revenue figure or majority owner. How are we supposed to fill out the Enterprise Frontier Safeguards application?**

Skip them. In the application for Enterprise Frontier Safeguards (beta), a public body such as a government agency leaves out the finance figure, majority owner and registration details, and instead adds a government web page that names it.

Universities follow similar rules. A private university adds an accreditation ID and may omit the registration number. A public university adds both an accreditation ID and a government page naming it, and may omit the finance figure, majority owner and registration number.

One exception matters: a separate legal entity, or a lab, enterprise or fund that a government owns or controls, still provides its registration details.